**Can a search tool return a summary line next to its hits?**

Not as a separate block. A developer might have a knowledge base tool prepend a `text` block such as "3 matches found" to its citable hits, but the Claude API answers that with a validation error. Tool results are stricter than user messages: user messages may combine block types freely, while a `tool_result` content array containing even one `search_result` block may contain only `search_result` blocks. The fix is to drop the extra block or move its text into the `content` array of one of the search results.